**A feature that is still specified but marked for retirement**

Two developers at a small agency notice a retirement notice on a part of the Model Context Protocol (MCP) specification. Ade is starting a new server next week and had planned to use it. Lena has a two-year-old client project that already depends on it. Both ask whether the notice matters, since the text is still there.

The notice means that the feature is Deprecated under the MCP feature lifecycle policy. A Deprecated feature remains in the specification but is scheduled for removal, and its migration path is documented.

The expectation differs for the two developers. Ade's server is a new implementation, so it should not adopt the feature. Lena's project is an existing implementation, so she should follow the documented migration path and finish before the earliest removal date, which the Deprecated registry lists.